**OBF and ZAK tokens for Zoom meetings outside an app's account**

The App Privilege Token (OBF) and the ZAK token are the two authorization options that the zoom-meeting-sdk-web skill, in the partner-built Zoom plugin, gives for the Zoom Meeting SDK for Web. The skill states that beginning March 2, 2026, apps joining meetings outside their account must be authorized. It recommends OBF for bots, passed as `obfToken` in `ZoomMtg.join`, and assigns ZAK to host operations, passed as `zak`.

```javascript
ZoomMtg.join({
  ...
  obfToken: 'your-app-privilege-token'
});

ZoomMtg.join({
  ...
  zak: 'host-zak-token'
});
```